`fetch_messages` is the tool in the Claude Code Discord plugin that pulls recent history from a channel. Results are ordered oldest-first and capped at 100 messages per call. Every line includes the message ID, which the assistant can pass as `reply_to` in the `reply` tool, and messages with attachments carry the mark `+Natt`. Because Discord's search API isn't exposed to bots, this tool is the only lookback available.